When packaging instructions and helper scripts as a custom Agent Skill for Claude, two layouts are accepted at upload: `SKILL.md` directly at the upload root, or `SKILL.md` at the top of one folder that encloses everything, such as `financial_skill/`. That file is mandatory and carries YAML frontmatter with a `name` and a `description`. The directory containing it, plus any supporting scripts and resources, is called a Skill bundle.